Sending a direct message (DM) to a Discord bot is possible only for someone who shares a server with it, so the bot must first be invited to one. No permissions are technically needed for DMs alone. Turning on View Channels, Send Messages, Send Messages in Threads, Read Message History, Attach Files and Add Reactions at this point avoids a return visit once guild channels are wanted. For the Claude Code Discord plugin, the invite link comes from OAuth2 → URL Generator, using the `bot` scope and Guild Install as the integration type.